**Version thresholds in Anthropic Sandbox Runtime**

Anthropic Sandbox Runtime (`srt`) works as both a CLI tool and a library. Several of its behaviours depend on the version of a dependency or of `srt` itself.

**bubblewrap 0.4.0.** This is the oldest supported release of the Linux container runtime.

**bubblewrap 0.5.0.** This release changed how the mount point for a file bind is prepared. Below it, `srt` cannot apply a `denyRead` entry or a credential mask to a path that is not a regular file, such as a fifo, socket or device node. The older code creates a file at the destination instead of binding over the existing object, which blocks on a fifo and fails on a read-only mount. `checkDependencies()` detects the situation by running `bwrap --version`, once per `bwrap` path, and keeps the answer for the life of the process. An older version produces a warning that names the version found; `srt` does not refuse to run.

**zod 3.25.** The dependency range is `^3.25.0`. The library imports `zod/v3`, a path that exists from zod 3.25 on, and so it keeps the v3 API even when a dependency tree resolves `zod` to version 4.

**srt v0.0.77.** This is the last release in which a failing command on Linux could report status 0 when the wrap restricted the network and `binShell` was zsh. The cause was a bare `exit` closing the wrapper's cleanup trap, which zsh resolves to the status of the last command in the trap. From the next release on, the wrapped command's own exit status comes through. bash, which is the default, and dash were unaffected.